If a developer's sign-in to an Enterprise Admin Console organization has ended and Claude Code still launches after no more than one refusal, without using the organization's provider or gateway, that behavior matches a version older than 2.1.336. The wording of the refusal is another clue to the version. A message opening with `Claude Code did not start because your sign-in to your organization has ended` is the one that Claude Code 2.1.336 prints.